Zoom Apps are apps that run inside the Zoom client. They are a feature that a General App, the modular Zoom Marketplace app type, can include. The decision guide in the App Types reference of the partner-built Zoom plugin for Claude accordingly pairs the need "Build in-client app" with the answer "General App + Zoom Apps".